A medical director at a small drug company has to bring a first draft of a phase 2 study plan to a planning meeting, and she has only a blank template. The Clinical Trial Protocol skill (`skills/clinical-trial-protocol`) is meant for this job. It is a Claude Code skill in the Claude for Healthcare plugin of the GitHub repository anthropics/healthcare, and it generates clinical trial protocols for medical devices or drugs, phase 2 or 3. It bases them on NIH/FDA guidelines and on research into similar trials. She installs the experimental plugin with two commands:

```
/plugin marketplace add anthropics/healthcare
/plugin install healthcare@healthcare
```

What she brings to the meeting is a preliminary protocol only. The skill's README states that it does not constitute official FDA or IRB (institutional review board) determination or approval.